Claude for Financial Services Skills generate drafts of comps tables, valuation models, data packs and research reports, and the user is responsible for checking them. Before the output is shared, the numbers that matter should be traced back to their sources. With a comps spreadsheet, that can mean following two or three valuation multiples back to the underlying fundamentals. The check is recommended for all six Skills and as a habit beyond them. These Skills are currently a research preview, available exclusively to Claude for Financial Services users who get access from the waitlist.